A high school history teacher, Mr. Okafor, has a Claude Pro subscription. He wants Claude to dig through many sources on the causes of a nineteenth-century railway boom and give him citations for a lesson, but he cannot find where to switch that mode on.

The mode is called Research, and it is turned on from the chat itself. Mr. Okafor clicks the "+" button on the bottom left of the chat interface and then clicks "Research." A blue indicator appears at the bottom of the chat window, which shows him that Research is on. He can then type his question, and Claude begins a series of searches that build on each other.

Research is offered on the paid plans (Pro, Max, Team and Enterprise) in Claude on the web, Claude Desktop and Claude Mobile. It functions only with web search turned on.